`AnthropicFullAccess` is a policy on Claude Platform on AWS that includes both IAM permissions needed to read Access Transparency events, the records of Anthropic personnel viewing covered content. `UpdateComplianceSettings` allows the **Compliance API** toggle, and `ListComplianceActivities` allows reading the Activity Feed. To use them, sign in to the Claude Console from the AWS Console with the Admin role, turn on the toggle on the Compliance page (platform.claude.com/data-controls/compliance), and then read the feed.